Late on a Friday, Sofia's Electron app begins refusing to connect to Zoom meetings. The log shows a 401 and a complaint about the signature, and she is tempted to start digging through the interface code.

The fast decision tree in the Zoom plugin's Meeting SDK Electron preflight runbook, kept in Anthropic's knowledge-work-plugins repository, sends her elsewhere. For 401 or signature errors it names three suspects: backend signature claims, time skew, or an app credentials mismatch.

These relate to credentials the same runbook requires, namely a backend-generated Meeting SDK signature/JWT and the Meeting SDK app's Client ID and Secret. Sofia therefore inspects the claims her backend puts in the signature, checks whether clocks have drifted apart, and verifies that the Client ID and Secret in use belong to the right Meeting SDK app.